**I asked Claude Sonnet 5.6 to plan a rollout for my team, and the plan had no timeline or waiting periods. How do I get a schedule?**

Ask for a timeline directly, and state who will carry out the work. For example: "Include a timeline. My team will do this work."

The reason is a short note that the Claude API adds to the system prompt, telling Claude Sonnet 5.6 roughly how fast it writes. The model bases rough time estimates on that speed. When you give it a task, its estimate usually assumes that the model itself is doing the job, not your team. Plans from Claude Sonnet 5.6 might also omit timelines and waiting periods, such as those a rollout involves.